Keep the `create()` call or switch helpers: that is the choice when a 0.x beta request passes a raw JSON-schema dict as `output_format` and the project moves to the `anthropic` Python SDK 1.x. Staying on `client.beta.messages.create()` means wrapping the dict one level deeper:

```python
client.beta.messages.create(..., output_config={"format": {"type": "json_schema", "schema": Order.model_json_schema()}})
```

Switching is usually preferable. The Pydantic model `Order`, which produced the schema, goes directly to the `parse()` helper:

```python
client.beta.messages.parse(..., output_format=Order)
```